A grocery ordering assistant gives Claude a `check_stock` function that queries the store's database. The developer reasoned that Claude must pause while it waits for the lookup, put the database call in the branch for `pause_turn`, and now the lookup never runs.

In the Claude Messages API, `check_stock` is a client tool, meaning one that the developer's own code executes. When Claude stops to call a client tool, `stop_reason` is `tool_use` and never `pause_turn`. The `pause_turn` value belongs to server tools such as web search, whose server-side loop has reached its iteration limit.

The lookup moves to the right branch, shown here in Python with the app's own `check_stock` function:

```python
if response.stop_reason == "tool_use":
    for block in response.content:
        if block.type == "tool_use":
            result = check_stock(block.input)
```

The result then goes back to Claude in a `tool_result` block. With Resumable Messages (beta) enabled, tool calls can also sit in earlier responses of the turn.